**REVIEW.md in anthropics/anthropic-sdk-csharp**

`REVIEW.md` is the code-review instruction file of the GitHub repository anthropics/anthropic-sdk-csharp, home of the official Anthropic SDK for C#. It sorts findings into two lists: issues to report as Important alongside functional bugs, and issues not to report. A generator writes most of the file. The part headed "This repository's own rules" is where rules for reviewing the repository's hand-written code belong, and a change anywhere else in the file belongs in the generator.